`enableAllProjectMcpServers` and `enabledMcpjsonServers`, the two Claude Code settings that approve MCP servers from project `.mcp.json` files, can go in any settings file. Folder trust limits where they count. In a folder whose trust dialog you haven't accepted, Claude Code honors them from user settings, managed settings and `--settings`, and ignores them in the shared project file, `.claude/settings.json`. The rule holds in the session and for the commands `claude mcp list` and `claude mcp get`.